An accountant who typed a request to "just pull balances" for her Tres Finance wallets wonders why she is still being asked what to collect, when her wording seemed clear. This matches the design of the TRES Finance plugin's `tres-data-collection-commit` skill, which triggers on-chain data collection (a "Commit"). In its balance-refresh example, the request already implies a mode, yet Claude presents both options and marks the one that suits the phrase:

```
What do you want to collect?
  1. Full data collection
  2. Balances only  ← fits "just pull balances"
```

The user then answers "Balances only." The skill instructs Claude not to skip the user-selection steps, since capturing the user's collection intent before firing the `triggerCommit` mutation is the point of the skill. The two modes differ in scope: full collection gathers transaction history and current balances, while balances only skips transactions and is much faster.